**Base44 is labeled "Powered by Claude." What does Claude actually do in it?**

Claude supplies the reasoning. According to Base44's listing in the Claude Marketplace, "Claude powers the reasoning inside every Base44 app." The claim applies to every app built on the platform, which teams use to create their own internal tools. The listing ties this to a practical result: a team can work with its own processes, its own data and its internal knowledge without handing the work off to a developer. An operations group or an HR group, for instance, is meant to keep the work in its own hands.